**Q: I'm nervous about this. If I have Claude build a WhatsApp bot with the AI Agents for GoHighLevel plugin, it comes out switched on from the moment it exists, doesn't it?**

No. The plugin's `create-ai-agent` skill always creates a new agent either switched off or in suggestion mode. It can build three kinds of agent in GoHighLevel: a Conversation AI bot, a Voice AI phone agent, or an Agent Studio agent. A Conversation AI bot can be made for SMS, web chat, WhatsApp, Instagram, Facebook or email, so your WhatsApp bot falls into that group. Turning it on is the job of another skill, `switch-agent-mode`, and the plugin's listing says an agent is switched on only after your yes.